**Q: I just became our IT admin and know very little about Claude. What tools do I have for controlling how the Claude Desktop app behaves for our staff?**

If your organization is on a Team or Enterprise plan, you have three. The first is admin console controls, which are toggles such as **Desktop**, **Cloud sessions** and **Remote Control** at https://claude.ai/admin-settings/claude-code. The second is managed settings files, which hold keys that override project and user settings for Claude Code sessions in Desktop. The third is device management policies, the MDM policies you apply to employees' computers. Check how each key is delivered, because not every key works through every route. For example, Desktop reads `sshHostCommands` from the managed settings file or MDM policy on the computer and ignores it in server-managed settings.